**I'm writing a client wrapper and reached the archive step for tunnel certificates. I figured it would be a DELETE on the certificate's URL. Is that how Anthropic's Tunnels API does it?**

It isn't. Archive Tunnel Certificate is a POST, sent to the certificate's path with `/archive` on the end:

```
POST /v1/tunnels/{tunnel_id}/certificates/{certificate_id}/archive
anthropic-beta: mcp-tunnels-2026-06-22
```

Your wrapper needs two values for the path, `{tunnel_id}` and `{certificate_id}`, and it has to send the `anthropic-beta: mcp-tunnels-2026-06-22` header that the Tunnels API requires. Bear in mind that the API is in research preview and may change without a deprecation period, which includes this archive endpoint.